# Code review: tool definitions for a web research agent

**Context:** a Python harness on the Messages API running `claude-sonnet-5-5` on deep-research questions.

**Submitted:**

```python
TOOLS = [
    {"type": "web_search_20260318", "name": "web_search", "max_uses": 10_000},
    {"type": "web_fetch_20260318", "name": "web_fetch", "max_uses": 10_000},
]
```

**Comment 1: this is direct tool calling.** The model calls search and fetch itself, and each result round-trips through the API. Please move to programmatic tool calling, where the model writes Python in a `code_execution` sandbox, calls both web tools from that code, and returns only a printed summary to the conversation.

**Requested version**, matching the Claude Cookbook agentic search harness of June 25, 2026:

```python
TOOLS = [
    {"type": "code_execution_20260521", "name": "code_execution"},
    {
        "type": "web_search_20260318",
        "name": "web_search",
        "max_uses": 10_000,
        "allowed_callers": ["code_execution_20260521"],
        "response_inclusion": "excluded",
    },
    {
        "type": "web_fetch_20260318",
        "name": "web_fetch",
        "max_uses": 10_000,
        "max_content_tokens": 1_000_000,
        "allowed_callers": ["code_execution_20260521"],
        "response_inclusion": "excluded",
    },
]
```

**Comment 2: `allowed_callers`.** This field marks search and fetch as callable from code execution, leaving `code_execution` as the one tool that the model calls directly.

**Comment 3: the tool version.** The tool prompt of `code_execution_20260521` states the sandbox's wall-clock limit per cell. Given that limit, the model splits a long search into shorter cells and avoids a single large loop that would time out.

**Comment 4: `response_inclusion`.** The value `"excluded"` holds search and fetch results inside the sandbox, so they are absent from the API response. It removes nothing else. Thinking, text, `server_tool_use`, code-execution results and compaction still arrive, and the loop round-trips them, for example with `model_dump()`.